More than 100 million companies, more than 500,000 buyers and more than 500,000 deals, written as 100m+, 500k+ and 500k+, make up the coverage claimed for one private-market database that can be reached from Claude. The same marketplace listing describes the data as "straight from the source" and calls the collection "the most exhaustive private-market database." The connector that makes this claim, and that brings the database into Claude, is Grasp.